**Fallback footers in `k12-lesson-differentiation`**

`k12-lesson-differentiation`, a skill in anthropics/k12-teacher-skills, tells Claude to proceed from best knowledge if the Learning Commons Knowledge Graph (KG) is not connected, and to add a footer to the teacher plan. For English Language Arts the footer reads: "Generated without the Learning Commons KG. Standard text, prerequisite grounding, and learning components reflect general best practice." For science, where PE means Performance Expectation, it reads: "Generated without the Learning Commons KG. PE grounding, OpenSciEd alignment, and progression reflect general best practice."